Sometimes a mockup, schema or snippet in a plan carries a risk that the person reviewing it ought to consider. The html-plan skill, in anthropics/claude-plugins-community on GitHub, handles this with a note of one or two sentences placed beneath that exhibit, opened with a bold label such as `<strong>Risk</strong>`. Five tones are available (`info`, `warn`, `risk`, `ok`, `idea`). The block for the job is `doc-note`, shown here with the `risk` tone:

```html
<doc-note tone="risk"><strong>Risk</strong> One or two sentences.</doc-note>
```